A product lead at a freight-tracking company asks her engineer, Tomasz, a pointed question: his private trial in Claude went well, but will the public version behave the same once it's listed?

Mostly it will. Tomasz tested his MCP (Model Context Protocol) server as a custom connector, meaning one added to Claude by its URL. Custom connectors in Claude run on the same runtime as connectors from the Connectors directory, with exceptions in three areas: MCP Apps, file transfers, and skill scanning. What works as a custom connector will work after publication, apart from features that read the directory listing or that aren't available to every organization.

Tomasz can therefore tell her that the shipment lookups he tested should carry over. If the connector includes an MCP App or depends on file transfers or skill scanning, he should flag those parts as ones that may behave differently once it is published.